**Q: If Anthropic ever keeps some of our Claude content outside our own encryption key, where would we see that? A different endpoint?**

You see it on the feed you already read. For an organization using customer-managed encryption keys (CMEK), content that Anthropic preserves for safety reasons is re-encrypted outside your key so that the investigation can continue independent of it. Access Transparency then emits a separate `cmek_preserve` event on the same Compliance API Activity Feed that carries `anthropic_access` events, the records of human views. Both types have identical fields and differ only in `type`, so one parser handles both. An excerpt:

```json
{
  "type": "cmek_preserve",
  "resource_details": { "type": "message", "id": "msg_0ExampleExampleExample" },
  "reason_code": "policy_violation_investigation"
}
```

All other retained content remains under your key.